The counter-pattern rule in the lead-finder skill of Anthropic's Small Business plugin limits the fit rating, the 0 to 10 measure of how closely a prospect matches the owner's customer profile. A profile may include a counter-pattern, and the scoring guide's example is "under 10 employees churns". If the profile has one, any company matching it has its fit capped at 4, regardless of everything else about that company.